**I'm new to this. I've opened the local environment editor in Claude Desktop's Code tab. What format does it expect, and are my values sitting there in plain text?**

Type each variable as `KEY=value`, one pair to a line, then click **Save changes**:

```
MY_SERVICE_TOKEN=example-value
LOG_LEVEL=debug
```

They aren't kept as plain text, since Desktop stores them encrypted on your machine. Local sessions, the ones that run on your own computer, receive these variables. One exception applies: if Desktop sets a variable itself, as it does with `API_TIMEOUT_MS`, Desktop's value can replace the one you saved. Dev servers get the variables only once you restart Desktop.